**Q: My Claude API agent has a pile of tools and most go unused per request. Can I hide the rarely used ones until Claude looks for them?**

Defer them behind tool search. The Claude Cookbook's cost optimization notebook (August 9, 2026) puts the tool search tool first in the tools list and sets `"defer_loading": True` on every tool outside an always-on set. In Python:

```python
deferred = [tool_search] + [
    ({**t, "defer_loading": True} if t["name"] not in always_on else t) for t in TOOLS
]
```

Here `tool_search` is the tool search tool's definition, `always_on` holds the names that stay loaded, and `TOOLS` is your tool list. Savings aren't guaranteed: on the notebook's claims eval, deferral scored 8/10 and 9/10 at $543 and $537 per 10k tasks, against 10/10 at about $500 without it.